One extra link in the call chain turns an ordinary message request into a raw-response request in the Anthropic Java SDK. The plain form, `client.messages().create(params)`, yields a `Message`. Adding a step before `create` changes the result to an `HttpResponseFor<Message>` (package `com.anthropic.core.http`), on which `requestId()` gives the request's ID wrapped in an `Optional<String>`. That step is `withRawResponse()`.

```java
// Plain call
Message message = client.messages().create(params);

// Raw response
HttpResponseFor<Message> rawMessage = client.messages().withRawResponse().create(params);
```